**The Google Cloud organization policy check for EFS storage**

Checking your Google Cloud organization policies is step 1 of setting up customer-owned storage on Google Cloud Storage for Enterprise Frontier Safeguards (EFS), which is in beta on Claude Platform. Customer-owned storage keeps a workspace's Sealed Safety Data in a bucket in your own cloud account. The check confirms two things: that the setup file, a Terraform file from the Claude Console, is allowed to create its resources, and that it is allowed to give Anthropic access to your bucket. Step 2, creating and testing the bucket, follows.